# Bug report: image passed Token counting, then failed in the Claude Messages API

**Reported behavior.** An upload tool sends every floor-plan image to Claude's Token counting endpoint and labels it valid when a count comes back. Some images labeled valid are later rejected by the Messages API.

**Analysis.** The platform is working as designed. Token counting estimates an image's token cost from its dimensions and does not fully process the image. A returned count therefore does not establish that the image is inside the Messages API's request limits.

**What counting can verify.** It can show whether an embedded image would be resized, provided the block opts in:

```json
{
  "type": "image",
  "source": { "type": "base64", "media_type": "image/png", "data": "..." },
  "transformations": { "oversized_image": "error" }
}
```

Counting honors this field and rejects the embedded image exactly as Messages would. The error names the image's dimensions and the downsized target, which is the largest size at the same aspect ratio that every model named on the request accepts. It suggests scaling to at most that size or switching the setting to `"downsize"`.

**What counting cannot verify.** Floor plans supplied by URL or file ID are rejected by the counting endpoint without being fetched, so their `"error"` setting takes effect only when the Messages request is made.

**Suggested workaround, declined.** The reporter proposed changing `oversized_image` so that very large plans get through. The hard limits, 8,000 px on the longest side and the stricter per-image limit on many-image requests, are separate rejections that neither value overrides. A passing check also does not mean an untouched image: padding (which discards no content), format conversion and orientation correction still apply.

**Resolution.** The tool's label now reads "fits without resizing", and Messages-time rejections are handled separately.